Priya, a product engineer at a tutoring company, is sketching a web app that will run inside the Zoom client. She needs to know who is in the current meeting, and later she wants to list past recordings. She wonders whether both come from the same place.

They don't. The Zoom Apps architecture guide in the Zoom plugin's zoom-apps-sdk skill (anthropics/knowledge-work-plugins repository) describes three data access layers:

- **Contextual**: SDK APIs such as `getMeetingContext`, which give meeting, user and participant info and require only `config()`.
- **Server-side**: the REST API called via the backend, covering the full Zoom API (users, meetings, recordings), with OAuth tokens.
- **Header**: the `X-Zoom-App-Context` header, carrying user identity and meeting context, which requires the client secret.

Priya uses the contextual layer for the live meeting and the server-side layer for recordings.